**`mcp_server_url` across SDK languages, and what it accepts**

`mcp_server_url` appears as `mcpServerUrl` in Java, `mcpServerURL` in PHP, `McpServerUrl` in C# and `MCPServerURL` in Go. On a `wag` credential (workload authorization grant, a beta Claude Managed Agents feature) it identifies the MCP server to call. The value may run to 2,047 characters and must use the default port, a public ASCII hostname with no trailing dot, and no username or password. An MCP tunnel is not a permitted target.